**Q: If I only want data for some of my wallets, where does Claude get the list of choices from?**

From Tres Finance itself. When you choose specific wallets, the tres-data-collection-commit skill in the TRES Finance plugin for Claude Code has Claude fetch the wallet list so that you pick from real options. It uses this GraphQL query:

```graphql
query ListWalletsForCommit {
  internalAccount {
    totalCount
    results {
      id
      name
      identifier
      parentPlatform
    }
  }
}
```

The query asks `internalAccount` for a `totalCount` and, for each result, its `id`, `name`, `identifier` and `parentPlatform`. The `id` values are what your selection is later resolved to.